**More safety nets can't hurt, right? I'd like `fallbacks`, `resumption` and the credit token all on my retry.**

They don't stack. On the Claude Messages API, the fallback credit beta (`fallback-credit-2026-07-01`) has two exclusions. A retry that sends `fallback_credit_token`, the token that a refusal returns so that a second model can be tried at lower cost, can't set `fallbacks`. And a request that turns on `resumption`, the switch for Resumable Messages, can't send `fallback_credit_token`.

Pick one route per request. If you write the retry by hand, send the token and leave out both `fallbacks` and `resumption`. If you need no custom logic, server-side or client-side fallback applies the credit for you. If your requests use Resumable Messages, retry on another model with the resumption token, which gives the same credit.